The advice to omit `temperature`, `top_p`, and `top_k` in order to keep Anthropic's text watermark is scoped to six models. The watermark is the mark in text that supported Claude models generate, and the three parameters are sampling settings in a Claude API request. The models covered by the advice are:

- Claude Opus 4.6
- Claude Sonnet 4.6
- Claude Opus 4.5
- Claude Sonnet 4.5
- Claude Haiku 4.5
- Claude Opus 3 (model access on request)